The 1M-token context window of Claude Opus 4.8 holds roughly 555k words, or 2.5M Unicode characters, on the current tokenizer, which was introduced with Claude Opus 4.7. Models that came before that tokenizer fit about 750k words in 1M tokens, so the same token count now covers fewer words. Claude Opus 4.8 takes text and images as input and returns text.